Odile runs a bakery and is trying Claude Cowork for the first time to research flour suppliers. She doesn't yet know how Claude goes about a task, so she wants to be asked whenever it reaches for a tool it hasn't used or heads to a website it hasn't opened.

The **Manually approve** mode matches that wish. It is one of Cowork's three approval modes, the settings that control when Claude asks before taking an action. In Manually approve, Claude asks before using new tools or opening new sites. On an account where Chat and Cowork are separate options, Odile selects it from the picker below the message box, where its label is **Manual**. The other two modes, Automatically approve and Skip all approvals, have Claude run on its own or never pause at all.